**`poll failed:` with a TLS error in the self-hosted orchestrator**

`poll failed:` followed by a TLS certificate error, repeated as the orchestrator retries, means the Claude Code self-hosted orchestrator doesn't trust the certificate authority (CA) behind the certificate it received, as happens behind a TLS-inspecting proxy. Set `NODE_EXTRA_CA_CERTS` in the orchestrator's environment to a PEM file with the proxy's root CA, and set it for the runners that your `spawn-runner` hook starts too. The fix has worked when `connected` is `true` in the orchestrator's `/healthz` body. Self-hosted environments are in public beta on Team and Enterprise plans.